A nonprofit's developer draws a monthly pie chart of Claude Enterprise spending by model. Just before the holidays the chart job crashed while sorting labels, because one row had no model name at all.

The data wasn't corrupt. On December 22, 2026, Claude Enterprise cost and usage reports became able to carry `null` in three fields: `model`, `product` and `context_window`. The change covers both the Usage and Cost Analytics API and the Claude Enterprise Analytics API, and it applies to data from November 1, 2026 (UTC), so re-fetching November can surface nulls too.

Integrations must be updated to accept these values. For the chart, that means allowing `null` in all three fields when parsing, and grouping such rows under a label of the developer's choosing so their cost still appears in the total.